Direct REST-based purchases of travel eSIM data plans are handled through the Machine Payment Protocol (MPP) in one Claude marketplace plugin. That plugin belongs to an eSIM store covering 190+ countries, and its server also lets AI agents browse plans by country and compare prices. The store is Saily, and MPP support is a feature of the Saily MCP server.